Changing the host that receives API traffic from the Claude Platform `ant` CLI can be done through the environment or on the command line. The environment route is `ANTHROPIC_BASE_URL`, but the latest `ant` skips that variable when a named profile is passed with `--profile` and no key or token is piped in. A developer who wants a different host while also passing `--profile` can name the host directly with `--base-url`.